# Design note: templates and scripts in a custom skill for slide decks

**Context.** Our team asks Claude for slide decks often, and we repeat the same corrections about the outline and the color choices. Repeated work that should turn out the same way every time is where a custom skill pays off, especially when it needs a file or a script to come out right. A custom skill is a folder with a `SKILL.md` file of instructions and optional supporting folders.

**Decision 1: the outline goes in `assets/`.** That folder holds templates, images and data files that Claude copies or fills in rather than reads for guidance. Our `assets/slide-template.md` is:

```markdown
# [Deck title]
## Agenda
## [Section 1]
## [Section 2]
## Next steps
```

**Decision 2: the contrast check goes in `scripts/`.** This folder is for code that Claude runs while it follows the skill, and it suits work that a program does more reliably than written instructions. Our Python script, `check_contrast.py`, tests whether a text color has enough contrast against its background color.

**Decision 3: the script path uses `${CLAUDE_SKILL_DIR}`.** With it, the path resolves no matter where the skill is installed.

The instructions in `SKILL.md` point Claude to both files:

```markdown
1. For slides, start from `assets/slide-template.md`.
2. Before you finish, run `python3 ${CLAUDE_SKILL_DIR}/scripts/check_contrast.py` on any color pairs you chose.
```